A compatible older release of a Claude Code plugin needs to stay within the plugin's five highest git tags, because Claude Code tries at most five, in descending order. It also passes over pre-releases and any tag whose version is equal to or higher than the release the user can't run. An author who changes which Claude Code versions a plugin supports should therefore raise `version` in the same release. This fallback, available in Claude Code v2.1.323 or later, applies when a user is outside the newest release's `engines` range.